An enterprise architect at a logistics company keeps separate diagrams for the systems that run supply, finance and human resources, and each diagram was out of date within weeks of being drawn. What he wants is a single picture covering all of them. Tessera AI, listed on the Claude Marketplace as powered by Claude, offers this under the heading "See your whole estate." It provides one living map that covers four kinds of material: code, configuration, master data and transactions. The map spans systems such as SAP, Oracle, Workday and more. Because his company runs several of these at once, a shared map would replace the stack of separate drawings he currently reconciles by hand.